**Q: "Product Description" in the AI Fluency course: is that about writing marketing copy for something I sell?**

It isn't. In the AI Fluency Framework, from Claude Academy's "AI Fluency: Framework Foundations" course, the "product" is whatever Claude produces for you. Product Description means specifying the outputs you need from Claude for each task in your project.

Four things to state are format, style, length and level of detail. Suppose one task is summarizing your meeting notes. A Product Description might ask Claude for a bulleted list, written in a neutral style, no longer than one page, with decisions spelled out and side discussions left brief. It is one of three parts of Description, alongside Process Description and Performance Description.